Get Compliance Group is an endpoint of the Claude API, called as `GET /v1/compliance/groups/{group_id}`. It returns the details of one group, chosen by the ID placed in the URL path. A successful call answers with status 200 and a JSON object that describes that group: its identifier, name, description, assigned role IDs, how it was created, and its creation and last-update timestamps.

```
GET https://api.anthropic.com/v1/compliance/groups/{group_id}
```